A print shop's back-office console shows staff one screen of Claude API message batches at a time and waits for Enter before loading more. The Ruby developer's first attempt ran through the whole list without pausing.

That attempt used `auto_paging_each`, the Anthropic Ruby SDK iterator that fetches additional pages automatically. For more granular control, the SDK exposes the pages themselves. `page.data` holds the current page's items, so `page.data[0]` is the first one. `page.next_page?` reports whether another page exists, and `page.next_page` returns it.

```ruby
anthropic = Anthropic::Client.new
page = anthropic.messages.batches.list(limit: 20)
loop do
  page.data&.each { |batch| puts(batch.id) }
  break unless page.next_page?
  gets # wait for Enter
  page = page.next_page
end
```

With this loop, the console moves to the following page only after the operator presses the key, and it exits when none remains.